**Since `auto` is the recommended policy for the built-in tools in Claude Managed Agents, I get it by leaving the field blank, right?**

Recommended and default are different things here. With no `permission_policy`, `agent_toolset_20260401` falls back to `always_allow`, so built-in tools such as `bash`, `write` and `edit` execute automatically and nobody is asked first. The `auto` policy, where the server evaluates each call and runs it, denies it or pauses for approval, applies only when you write it out:

```json
{
  "type": "agent_toolset_20260401",
  "default_config": {
    "enabled": true,
    "permission_policy": { "type": "auto" }
  }
}
```

Placing it in `default_config` covers every tool in the toolset. This snippet also leaves all eight tools enabled, so disable `web_fetch` and `web_search` in `configs` unless the job needs them.